Before it executes, the agent in Claude Science writes out a step-by-step plan and waits for approval; this behavior is called Plan mode, and it is enabled by default. Code execution and file access are further controlled at the operating-system level. Seccomp hardening, SSRF and DNS-rebind defenses, and network egress through an allowlist proxy all belong to the Claude Science sandbox, which sits beneath the product's human-approval broker.